Raj manages a small design studio. While Claude is sorting files in a cloud session, Claude Desktop on his Mac asks whether to keep a folder connected at a location he has never seen. He didn't move that folder, and he doesn't recall asking for it to be moved.

He should click **Not now**. On macOS 14 or later, Claude Desktop asks this when it finds a connected folder under a new name or in a new place. The person at the keyboard isn't the only one who can cause that change: Claude can rename and move folders inside the folders you connect.

The test is simple. If Raj renamed or moved the folder himself, or asked Claude to, **Keep connected** is reasonable once he has checked both locations. Otherwise **Not now** keeps that session from using the folder until he connects it again.